**Too much data to paste into the prompt**

*My agent has to analyze a large sales export that lives in S3. It's far too big for a message. I'm on Claude Managed Agents with self-hosted sandboxes. Do I hand the file to Anthropic somehow?*

No. Leave the export in S3 and record its location in the session's `metadata` field when you create the session. An S3 path works, and so does a commit SHA when the input is code. Anthropic doesn't mount files or GitHub repositories into self-hosted sandboxes, so the session carries only a reference. The spawn script that launches your sandbox then retrieves the session, reads that reference and copies the export into the working directory before any tool runs. Managed Agents is in beta on the Claude API and Claude Platform on AWS.